A product analyst wants to know how many orders came in last week. The numbers sit in a SingleStore database, his SQL is rusty, and he is nervous about changing a table by accident.

The SingleStore plugin for Claude Code includes a slash command for going from plain wording to a query:

```
/singlestore-query
```

Its description is "Natural language to read-only SQL via MCP." The command turns a question written in natural language into SQL that is run via MCP. That SQL is read-only, so the command suits looking data up, and it isn't described as a way to write or alter data.

Connecting is the job of a separate command in the same plugin, `/singlestore-setup`, which connects to SingleStore via hosted MCP and verifies OAuth sign-in.